Omar dislikes three field names in the Model Context Protocol (MCP) add-on he maintains. In the early days he renamed things freely, but outside teams now build on his work, and he is tempted to fix one name per week.

What an MCP extension may change depends on its stage. While it was Experimental, anything could change at any time. It is now in Beta, where additive changes are preferred, such as new optional fields or capability flags in the settings object.

Renaming a field is a breaking change. Beta allows breaking changes, but they should be rare and batched, announced in the Working Group or Interest Group first, and recorded in a changelog. Omar should therefore group the three renames into one change, announce it to the group beforehand, log it, and add or increment the `revision` string in the settings object.